Three seconds is the shortest clip and fifteen the longest on the duration grid of one QuickDesign video model, and every length on that grid has a separate price looked up per second, a scheme called `duration_lookup`. Since the amount depends on the length chosen, the QuickDesign skill advises looking it up in the QuickDesign CLI before a job is submitted. The model is Kling 3 Pro, and the check is:

```bash
quickdesign cost kling-3-pro -d <n>
```